**I've heard the tax-season-organizer skill's base estimate leaves out the QBI deduction and hands it to the accountant. True?**

True. The skill, part of Anthropic's Small Business plugin, defines adjusted net income, the figure used for the tax calculation, this way:

```
Adjusted net = net profit − (SE tax ÷ 2) − QBI deduction (if applicable)
```

Here SE tax is self-employment tax, and the QBI deduction is a deduction of up to 20% of qualified business income. Although the formula has a place for it and the skill calls it significant for many small businesses, the QBI deduction is not included in the base estimate. Claude is told to note that omission and to say that the accountant should apply it.